**Which Claude Connector fits which job**

Error tracking, payment data and issue tracking each had a matching integration in Claude as of October 31, 2025: Sentry, Stripe and Linear respectively. For design assistance there were two, Canva and Figma. CRM task automation went through Hubspot, and workspace documentation through Notion. Anthropic listed these, among many more, in its article "What is Model Context Protocol?" and calls them Claude Connectors, its name for Model Context Protocol (MCP) servers connected to Claude.